A tool input can parse cleanly and still be incomplete. With `eager_input_streaming` enabled on a Claude API tool, the Anthropic Python SDK turns an input cut short by the output limit into a valid partial object. For a response with `tool_use` blocks, the loop must skip execution and the request needs a larger token allowance. The stop reason that reveals this is `"max_tokens"`, also the name of the parameter to raise.

```python
# reached only when response has tool_use blocks
if response.stop_reason == "max_tokens":
    raise RuntimeError("tool input truncated; retry with a higher max_tokens")
```